One fewer header was needed in certain requests to Claude starting May 30, 2024. A beta header is a request header that opts a call in to a feature still in beta, and Anthropic stopped requiring one for a feature that graduated that day on the Claude API, on Amazon Bedrock, and on Vertex AI. The feature that graduated was tool use.